Before a plugin is added in Claude for Government, the administrator gets to check its name, version, description and any **Runs code** warning in a preview. That preview appears once a file is dropped in, after clicking **Add plugins** on the **Config** page's **Plugins** card. If the file is one skill or one plugin package, two steps remain: selecting its install behavior, which governs how members receive it, and clicking **Add plugin**. Plugins added this way are saved immediately.